**Large files and a small key service**

Floor plans uploaded to a renovation-quote tool can be very large, and its developer wonders whether the company's Google Cloud key service will have to receive each one once the company's own key guards what Anthropic stores.

It will not. Under customer-managed encryption keys (CMEK) on Claude Platform, stored data never goes to the customer's key management service (KMS); it stays at Anthropic. Anthropic encrypts and decrypts it with data keys, and the customer's key in Google Cloud KMS wraps and unwraps those data keys. The items that travel between Anthropic and the customer's cloud are therefore data keys, not floor plans. The customer's key stays in the KMS throughout. The developer should plan for wrap and unwrap calls, each a round trip that can add a little latency to reading and writing stored data.